Security and monitoring is the Admin API group of sensitive actions that affect how a Claude Console organization is protected or monitored. By default they need an `org:admin` access token. `POST /v1/organizations/ip_allowlist` replaces the IP allowlist, and `POST /v1/organizations/compliance_settings` turns the Compliance API on or off. Requests under `/v1/organizations/telemetry_destinations` add, change, delete and test (`/{destination_id}/test`) an OpenTelemetry destination, or add and remove its workspaces (`/{destination_id}/workspaces/{workspace_id}`). Even with the exception for API keys, a Console Admin API key can't add, change or delete a destination or change its workspaces.